A dental-supply distributor logs every Claude call into its own database table just to learn which key and which model generate the traffic. Claude Platform already keeps that history in the beta Usage and Cost Analytics API.

`GET /v1/organizations/analytics/usage` returns token and request counts, and `GET /v1/organizations/analytics/cost` returns USD cost. Both break results down by dimensions such as `model`, `workspace_id`, `api_key_id`, `service_tier`, `product` and `actor`, chosen with repeated `group_by[]` parameters:

```
starting_at=2026-09-01T00:00:00Z&ending_at=2026-10-01T00:00:00Z&group_by[]=api_key_id&group_by[]=model
```

A request accepts up to five dimensions, so the six named above can't all go in one call. Any dimension left out of the grouping comes back as `null`. In this example `workspace_id` is `null` on each row because it wasn't requested, and the importer must allow for that.